Each company's support processes carry their own nuanced business logic, and one executive reports that Claude can navigate it "while catching potential errors before they happen." The same executive calls Claude uniquely skilled at following intricate processes with many steps and doing so with high accuracy. These are the words of CTO and co-founder Ashwin Sreenivas, published on Anthropic's customer support solutions page.